**Code review: a Python tool-calling agent on the Claude API with thinking**

The agent under review runs a tool loop, in which Claude calls tools and the code returns results until Claude answers. It is meant to use thinking, Claude's reasoning before it responds. Here `response` is the message that the Claude Python SDK returns.

**1. Reading the answer by position**

```python
answer = response.content[0].text
```

A response that includes thinking opens with a `thinking` block, so `content[0]` has no `text` field and this line fails. Select blocks by `type`:

```python
answer = "".join(
    block.text for block in response.content if block.type == "text"
)
```

**2. Throwing away empty thinking blocks**

The agent stores only the `text` blocks in its history, on the theory that thinking blocks with no text are junk. An empty thinking block that has a signature is valid. Please send it back to the API the same way as every other block.

**3. Forcing the tool call**

The agent sets `tool_choice` to `any` on each request and then logs a warning that no thinking block came back. That setting is the cause. With `any` or a named tool, the response starts with the tool call. Switch to `auto`, and state in the prompt when Claude should call the tool.

**4. Changing the thinking setting mid-loop**

After the first tool result, the agent alters its thinking setting for the next request. When the setting changes during a tool loop, the API can drop thinking for that request, and it returns no error, so the agent's exception handling won't notice. Move the change so that it happens between turns.